**When Claude audits a cookbook notebook, which parts does it check for recurring mistakes, and where does it get its examples of good and bad?**

The cookbook-audit skill in Anthropic's claude-cookbooks GitHub repository directs Claude to flag common anti-patterns, meaning recurring bad practices, in four areas: the introduction, the setup, the code presentation and the conclusion. Each area has a short list of issues to watch for and one preferred pattern. For detailed good and bad examples, the skill sends Claude to `style_guide.md`. The skill also says to always read that file first, before conducting an audit, because it contains the canonical templates and examples to reference.